`schedule.cron.expression` is a read-only string in the `anthropic_beta_deployment` data source of the Anthropic Terraform provider. It contains a 5-field POSIX cron expression for the deployment's recurring schedule, with the fields in this order: minute, hour, day-of-month, month, day-of-week. The day-of-week field takes 0-7, and both 0 and 7 mean Sunday. This example means weekdays at 9am:

```
0 9 * * 1-5
```